Docket-watcher is a scheduled agent in the litigation-legal plugin of Anthropic's Claude for Legal repository. It monitors court dockets for filings and deadlines, and it is listed as scheduled, with no slash command. The plugin's setup command, `/litigation-legal:cold-start-interview`, covers three topics: risk, landscape and house brief style. As with all Claude for Legal plugins, the output is a draft for attorney review.